A technical writer named Dev has been asked to polish the instructions that a team's chat assistant follows. He searches the TypeScript code for the wording and comes up empty.

In the Slack × Claude Managed Agents quickstart (`managed-agents/slack` in anthropics/claude-quickstarts), the agent is defined in a Markdown file. The `ant apply` command of the `ant` CLI reads the agent from `agents/slack-assistant.md`. That file has two parts: its frontmatter is the agent's configuration, and its prose is the system prompt. Dev's edits belong in the prose.

The agent's environment is kept in its own file, and `ant apply` reads it from `environments/slack-assistant.yaml`. Both resources are first created with one command, which shows a plan and waits for approval:

```bash
ant apply agents environments
```

After Dev edits the agent file, a bare `ant apply` publishes a new version of the same agent.